**Decision guide: does the "Help Improve Claude" toggle apply to you, and what will it do?**

*Which product do you use?* If you are on a consumer plan such as Claude Free, Pro or Max, the "Help Improve Claude" instructions apply, and they also apply when you use Claude Code from an account on one of those plans. If you use a commercial product such as Claude for Work or the Anthropic API, these consumer instructions are not the right reference, because commercial products are covered separately.

*Do you want future activity kept out of model training?* Turn the toggle off. Anthropic then leaves new chats and coding sessions out of future model training, except that conversations flagged by its safety classifiers may still be used for trust and safety purposes.

*Are you hoping to remove your data from models that already exist?* The toggle cannot do that. Switching it off keeps previously stored chats and coding sessions out of future training runs, but data already included in training that has started, or in a finished model, remains there.

*Are you at a computer?* On desktop or in a browser, select your name in the settings menu and click the drop-down button, then open Settings, then Privacy. Under "Help Improve Claude," click the button to set it off or on.